It is the start of an on-call shift, and a cloud engineer wants three things quickly: to see which warnings are currently open, to learn what kinds of assets the inventory tracks, and to search that inventory for the machines involved.

His company uses JupiterOne, a platform that maps cloud resources, identities, devices, vulnerabilities and their relationships into a queryable graph. The JupiterOne connector for Claude includes a tool for each need:

- `get-active-alerts` retrieves active alerts, which the connector lets him triage.
- `list-entity-types` is for exploring the entity types in the graph.
- `execute-j1ql-query` runs J1QL queries, the queries used against the JupiterOne asset inventory.

He works in natural language, since that is how the connector lets users handle the graph. All three tools run with his existing JupiterOne user permissions, as the marketplace listing states for every action.